**One combined count across all MCP servers**

Deferrable tool definitions in the Claude Agent SDK are added up together, not server by server. MCP tools from every server go into the sum unless marked `alwaysLoad`, and so do the built-in tools that load on demand. Bash, Read, Edit and similar core built-ins stay out of it. The sum also shifts if a mod in one of your plugins defers a tool or loads one upfront. This single figure is compared with the 10% context-window threshold that activates tool search under `ENABLE_TOOL_SEARCH=auto`.